A build engineer noticed that a misspelled field slipped into his team's Claude Code plugin manifest, and he wants the pipeline to stop such mistakes before a release.

Claude Code has a validator that runs from the shell:

```bash
claude plugin validate --strict ./your-plugin
```

When nothing is wrong it prints `✔ Validation passed`. The `--strict` flag is the part to keep in CI: it makes warnings fail the run too, with exit code 1. An unknown manifest field is one such warning, which covers his typo, and a missing `version` is another.

That second warning creates an exception. A plugin in a git-hosted marketplace may deliberately omit `version` from `plugin.json` so Claude Code uses the commit SHA. If his team chose that approach, he should drop `--strict` from the command.